**Q: Which Claude Code version first supported Skills?**

Version 2.0.20. Anthropic's changelog for that Claude Code release has a single entry: "Added support for Claude Skills". It came shortly after 2.0.12, which released the Plugin System, and sits between 2.0.19, which began auto-backgrounding long-running bash commands, and 2.0.21, which added an interactive question tool. A related change arrived later, in Claude Code 2.0.43, which added a skills frontmatter field for declaring skills to auto-load for subagents.